To let a stalled quiz-writing agent finish, a trivia app's developer adds two cents to its previous limit of `"200"` ($2) and submits `"202"`. The update comes back with a 400 error.

The old limit is the wrong starting point. On Claude Managed Agents (beta), a session budget is checked between model requests, so the consumed list cost (spend at public list rates) usually ends a fraction beyond the cap when the session pauses. A new `max_list_cost` must be strictly greater than that consumed cost. The developer should read `usage.list_cost` from the session and build on it.

Matching the reported number isn't safe either. It is rounded to whole cents and can be slightly under the exact cost that the check uses, so the new cap should be at least one cent higher. If the session reports `"204"`, the update needs `"205"` or more.